Thirty separate requests, one for each date, feed an event planner's calendar of daily Claude spend. The developer then throws away all rows except those for one conference.

One Usage and Cost Analytics API request can replace the loop. Setting `time_bucket_width` to `1d` returns separate rows for each day, shown here in Python:

```python
import anthropic

client = anthropic.Anthropic()

rows = client.beta.organization.analytics.cost.list(
    starting_at="2026-11-01T00:00:00Z",
    ending_at="2026-12-01T00:00:00Z",
    group_by=["claude_project_id", "tags.claude_project[cost_code]"],
    time_bucket_width="1d",
    limit=1000,
)
```

Adding a project or project tag filter to a report returns only the rows for one claude.ai project or one code. A project tag is a label on a project, such as `cost_code` with value `CC-4410`. Either variant can cover up to 31 days, and separate limits apply to shorter time buckets and other dimensions. Reports by project and project tag are in beta, for Claude Enterprise organizations with access to project tags.